A gym owner writes that she was charged twice for her booking software. Tomás, who handles accounts at the vendor, needs a reply that explains the error and says what happens next.

The customer-support plugin in Anthropic's knowledge-work-plugins repository has a `/draft-response` skill with a template for a billing or account issue. It opens by acknowledging that billing issues need prompt attention. Next comes a clear, factual explanation of what happened and of the impact on the account, such as charges or access. The fixing actions follow as a list, with a timeline.

The next line depends on the case. When the fix is immediate, Tomás writes, "This has been corrected and you should see the change reflected within [timeframe]." When it needs investigation, he writes, "I'm escalating this to our billing team and will have an update for you by [specific date]."